**Runbook: the desktop behind a computer use agent stops responding**

*Scope.* This runbook covers a self-hosted Python executor for Claude's computer use tool, `computer_toolset_20260801`, a client toolset in which Claude requests actions and your application performs them.

**1. Identify the display.** Claude needs a display to interact with. It is either a virtual display that you created, typically with Xvfb (X Virtual Framebuffer) or similar technology, or an existing display that the executor connects to. Check whether it is locked or unavailable.

**2. Confirm that Claude was told.** A failed action is reported as a `tool_result` with `is_error: true` and a short description. For a failed capture, the outgoing `"role": "user"` message should hold a block like this one:

```json
{
  "type": "tool_result",
  "tool_use_id": "toolu_01A09q90qw90lq917835lq9",
  "toolset_name": "computer",
  "content": "Error: Failed to capture screenshot. Display may be locked or unavailable.",
  "is_error": true
}
```

Verify that `tool_use_id` matches the `screenshot` call and that `toolset_name` is present. Error results carry it just as successful ones do.

**3. Separate display faults from code gaps.** In the common Python pattern, each action runs inside a `try`, and any exception becomes error content:

```python
except Exception as err:
    result["content"] = f"Error: {err}"
    result["is_error"] = True
    failed = True
```

Different causes therefore share one shape, and the message tells them apart. Content that begins `Error: Unknown or unimplemented member:` comes from the dispatcher's final line, `raise ValueError(f"Unknown or unimplemented member: {name}")`. It means that no handler exists for that action name, so repairing the display will not help.

**4. Read the rest of the turn.** Once `failed` is set, the remaining computer actions in that turn are skipped. Their results read `Not executed: an earlier computer action in this turn failed.`, so look at the first error result in the turn for the cause.